**Q: Porting a Ruby service to streaming. Will the per-model settings on my Claude fallback entries carry over?**

Only two of them will. A fallback entry is one item in the list of models that the client-side fallback middleware (beta) retries a refused request on. During a stream, the Ruby SDK applies an entry's `model` and `speed` and ignores its other settings. The TypeScript, C# and Java SDKs have the same limit.

For any other setting you depend on, pick one of two routes. Put the value on the request itself, which works because the retry sends your original settings, or leave streaming off for that particular request.